Individual content blocks in a local session transcript can be truncated by the Compliance API, but a whole message can still be too large afterward. The Retrieve local session messages endpoint has a server-side size bound per message, and a message that remains above it after per-block truncation comes back with no content. Such a turn is labeled with provenance type `content_unavailable` and the reason `oversize`.